**Q: Which Claude Code events does the built-in agents-md mod actually hook?**

It hooks four. agents-md is a mod, meaning a plugin that ships inside Claude Code and keeps its behaviour in a hooks module, and it reads `AGENTS.md` files as project instructions. Its hooks are on these engine events:

- `session.start`, where it reports the configured mode.
- `prompt.context`, where it changes the list of instruction files that the engine renders.
- `agent.spawn` on `fork: true`, where it tracks which nested files a forked agent already has.
- `tool.call` on `Read`, where it attaches a subdirectory's `AGENTS.md` after the tool result.

The `session.start` hook runs in every mode of the `instructionFiles` option, while the other three act only in certain modes.